Session events, span events and agent events are the three categories that a Claude Managed Agents session (beta) sends back to your application. Taken together, they report the state of the session and the progress of the agent. `session.status_idle` and `session.error` are examples from the session group, and `agent.message` belongs to the agent group.